**Methods and events compared, topic by topic, in Zoom Client View**

The Zoom Meeting SDK Web Client View exposes two kinds of API on its global `ZoomMtg` object. Methods perform an action, and events, registered with `ZoomMtg.inMeetingServiceListener(eventName, (data) => {...})`, report state. The Zoom plugin's Client View skill lists both kinds for several of the same topics.

| Topic | Methods | Events |
|---|---|---|
| Recording | `record({ record: true })` starts it, `false` stops it | `onRecordingChange` |
| Screen sharing | `startScreenShare({})`, `shareSource({ source })` | `onShareContentChange`, `receiveSharingChannelReady` |
| Virtual background | `setVirtualBackground({ imageUrl })`, `lockVirtualBackground({ lock: true })` | `onVbStatusChange` |
| Host claim | `claimHostWithHostKey({ hostKey })`, `reclaimHost({})` | `onClaimStatus` |

Several rows carry conditions. `shareSource` shares one specific source and is meant for Electron. `lockVirtualBackground` is a host action. For recording, `showRecordFunction({ show: true })` shows or hides the record button, which is a separate job from starting a recording.

On the event side, `onRecordingChange` reports recording status, `onShareContentChange` reports share content, and `receiveSharingChannelReady` signals that the sharing channel is ready. Host claim status arrives through `onClaimStatus`; the related methods claim the role with a host key and take it back.

Virtual backgrounds also have two query methods. `isSupportVirtualBackground({ success })` checks support, with the answer at `data.result.isSupport`, and `getVirtualBackgroundStatus({ success })` reads the current status.

Three further events fall outside the table: `onJoinSpeed` for join metrics, `onFocusModeStatusChange` for focus mode and `onPictureInPicture` for picture-in-picture status.